A desktop administrator at an insurance software firm restricted plugin sources in the app's configuration. It works on most laptops, but not on a group that received a standalone Claude Code policy last year.

Claude Desktop on 3P passes configuration keys to Code sessions in two ways. Always-applied keys go directly to the Claude Code process as environment variables or launch options. Other keys, such as `userPluginMarketplacesEnabled`, `allowedEgressHosts` and `blockReadsOutsideWorkingDirectories`, are translated into Claude Code managed settings and supplied to the session as policy.

Keys in the second group take precedence over user and project settings, so a developer's own settings don't win against them. A separately deployed Claude Code policy, however, can replace them. The administrator should check the affected laptops for that older policy, since it may be what displaces the app's restriction.